**Customer use** describes any product built on Claude that people outside your company use, whether or not it is a promptable offering (one where they prompt the model and get open-ended responses). The data retention exemption from the Enterprise Frontier Safeguards (beta) application excludes such products. To use supported Covered Models, which require data retention, under Legacy zero data retention (Legacy ZDR) there, you choose between separate terms and, for companies with no promptable offering, access without the terms. Choose before Finish setup, because you can't reverse the setting yourself once the product's organization has it.